**Seer availability in the Sentry triage quickstart**

Seer, which the Sentry triage quickstart (`anthropics/claude-quickstarts`) asks for root-cause analysis and remediation guidance, can be unavailable without any authentication problem. The organization may not have enabled it, the plan may not include it, repository/code mappings may be absent, or the issue category may not be supported. The quickstart's agent is set up to try Seer once per run and then label the rest **Model hypothesis** instead of retrying. A result from Seer is treated as evidence-backed advice, not as permission to run Autofix or open a pull request.